**Q: I'm new to this field. Can you give a concrete example of the kind of care gap that Qualified Health is trying to close?**

Anthropic's case study on Qualified Health uses heart failure as its example. A patient may receive a new diagnosis of heart failure and be started on therapy, but the medications and dosages may not align with the latest guidelines. A cardiology team, even one at the same hospital, may know those guidelines, yet it would not be aware of whether newly diagnosed patients are receiving guideline-directed care, meaning treatment that follows them. The gap matters because, as the case study notes, guideline-directed care improves mortality. Qualified Health's Claude-powered platform screens patient records so that cardiologists can see such cases.